**Decision guide: will prompt caching help your Claude application on Amazon Bedrock?**

Prompt caching lets Claude reuse the processing it did on earlier input. Three questions show whether an application stands to gain from it.

**1. Does the application send the same content more than once?**
If every request is entirely new text, prompt caching has nothing to reuse and is not useful. Repetition is the one requirement that cannot be skipped. In real applications it occurs extremely frequently, so check carefully before answering no.

**2. Which parts of the requests repeat?**
Three kinds of content commonly reappear across the requests in a session:

- system prompts
- conversation history
- large documents that are being analyzed

An application that resends any of these has overlapping content to cache.

**3. How close together are the requests?**
Claude Academy's course "Claude with Amazon Bedrock" gives the cache a lifespan of 5 minutes. The benefit is therefore greatest in conversations or workflows that make several overlapping requests within a short timeframe.

**Typical outcomes**

| Application | Fit for prompt caching |
|---|---|
| Chatbot with an active user | Good: earlier turns are resent with each message |
| Document analysis tool taking several questions in a row | Good: the document repeats |
| Any system that maintains conversation context | Good: the context overlaps from request to request |
| One-off requests that share no content | Not useful |